To save time, the operator of a 3D-printing farm fires off all of Claude's requested actions at once in the desktop slicing program. The resulting screen captures sometimes show the old layer height, taken before the new value was entered.

Those grouped requests are a batch action in the computer use toolset (`computer_toolset_20260801`) on the Messages API. Claude Opus 5.6 can plan a short sequence, for instance click, type, screenshot, and return it as several `tool_use` blocks within one response. The shape matches parallel tool use, with one difference: the application has to execute the blocks one after another, never concurrently. An abbreviated batch:

```json
[
  {"type": "tool_use", "name": "left_click", "input": {"coordinate": [640, 60]}},
  {"type": "tool_use", "name": "type", "input": {"text": "0.2"}},
  {"type": "tool_use", "name": "screenshot", "input": {}}
]
```

Full blocks also carry an `id` and `"toolset_name": "computer"`.